**`org_chat_cowork_unified_enabled` and `org_chat_cowork_unified_disabled`**

`org_chat_cowork_unified_enabled` records that the organization's setting for the unified Chat and Cowork experience was turned on, and `org_chat_cowork_unified_disabled` records that it was turned off. Both are compliance activities listed by the Claude API at `GET /v1/compliance/activities`. Each has `previous_value`, the setting's value immediately before the change, and `current_value`, its value immediately after. These two booleans are optional and nullable.

```json
{
  "type": "org_chat_cowork_unified_disabled",
  "previous_value": true,
  "current_value": false
}
```